GitHub's branch rules are a team's control over force-pushes, merges, auto-merge, review dismissals, and pushes to branches other than the pull request's, and they take effect only on branches where rules are set. Requests such as these pass through Anthropic's service without being refused when they come from PR Steward, the agent for open GitHub pull requests, running in an Anthropic-hosted environment.